A developer runs a chatbot builder on Claude Platform and already has a user profile for every account. She drafts a settings toggle that would let any account switch on no-retention handling. The toggle doesn't match the rules for offering zero data retention (ZDR) to end customers, her company's own customers.

On the models that her company's ZDR terms cover, ZDR may be offered only to eligible business customers. Not every end customer qualifies, and having a user profile doesn't make one eligible. She has to check eligibility, and ineligible accounts stay on standard retention.

One of her clients is a marketing agency that uses the builder for its own staff and also serves Claude-powered bots to its own customers. When an end customer serves Claude onward like this, only its internal use can get ZDR, so the agency's customer-facing bots can't.